`RTMSClient` is the class that the partner-built Zoom plugin (anthropics/knowledge-work-plugins) uses in its example of RTMS, Zoom's SDK for live meeting transcript streaming. It is imported from the package `@zoom/rtms`, and its constructor receives three values: `clientId`, `clientSecret` and `secretToken`. The example takes each one from an environment variable.

```javascript
import { RTMSClient } from "@zoom/rtms";

const client = new RTMSClient({
  clientId: process.env.ZOOM_CLIENT_ID,
  clientSecret: process.env.ZOOM_CLIENT_SECRET,
  secretToken: process.env.ZOOM_SECRET_TOKEN
});
```